The Probe SDK reference map in the partner-built Zoom plugin for Claude (GitHub repository anthropics/knowledge-work-plugins) names three pages as canonical documentation for the Zoom Probe SDK. The product docs are at https://developers.zoom.us/docs/probe-sdk/, the get-started guide is at https://developers.zoom.us/docs/probe-sdk/get-started/, and the API reference is at https://marketplacefront.zoom.us/sdk/probe/index.html. Under a separate heading, the map places the changelog at https://developers.zoom.us/changelog/probe-sdk/.